**The laptop that ran our EFS storage Terraform got wiped, and now a fresh apply errors at the bucket. What happened?**

You lost the Terraform state. The Terraform file for customer-owned storage on Amazon S3 in Enterprise Frontier Safeguards (EFS, in beta) contains no backend block, so Terraform stored its state locally, in the folder where the apply ran. Without that state, the next apply fails when it reaches the bucket.

There are two ways out: restore the state, or run `terraform import` for the resources. Going forward, preserve the entire folder, and make sure these come with it:

- `terraform.tfstate`
- `.terraform/`
- `.terraform.lock.hcl`